**I've shipped Zoom apps before. If I add a scope such as `chat_channel:read` to my app in Zoom Marketplace, existing users get it automatically, correct?**

Often they do not. The scopes reference in the team-chat skill of the partner-built Zoom plugin for Claude (in the anthropics/knowledge-work-plugins repository) flags this as a pitfall: "After adding scopes in Marketplace, users often need to reauthorize to grant them."

A scope is a permission that the app requests, and reauthorizing means that the user goes through the app's authorization again to grant it. For a Team Chat app that has just gained `chat_channel:read` in Marketplace, expect that users who authorized it earlier may have to reauthorize. The warning says "often", so it describes a frequent need and not a rule for every case.